**Parallel Claude Code instances**

Parallel Claude Code instances are several copies of Claude Code running at the same time, each assigned a different task on one project. One might add logging while a second adds support for .pptx files and a third investigates a failing test. Claude is lightweight, so starting several copies is easy, and the result resembles a team of virtual software engineers. Instances that share the same files can overwrite or contradict one another, so each one needs its own separate workspace.